Claude Sonnet has four models in the Active state, which marks a model as fully supported and recommended. On Anthropic-operated platforms such as the Claude API, their tentative retirement dates are:

- `claude-sonnet-4-6`: not sooner than February 17, 2027
- `claude-sonnet-5`: not sooner than June 30, 2027
- `claude-sonnet-5-5`: not sooner than September 28, 2027
- `claude-sonnet-5-6`: not sooner than December 21, 2027

Partner-operated platforms, namely Amazon Bedrock and Claude Models on Google Cloud (Google managed), set retirement schedules of their own.